**Four automation jobs, matched to Claude Admin API credentials**

A platform team with a Claude Console organization wants to move routine chores out of the Console and into code. The Admin API covers members and roles, invites, workspaces and their members, and API keys. It also serves Claude Enterprise organizations, though most of its overview documentation applies only to Claude Console. It accepts three credentials: a Console Admin API key, an access token with the `org:admin` scope, and a personal or service account key scoped to the organization.

| Job | Credential | Reason |
| --- | --- | --- |
| Auditing API keys from an admin's script | Console Admin API key | It starts with `sk-ant-admin...`, and only a member with the admin role can provision it. |
| Reading organization info as a service account | Service account key scoped to the organization | It has the permissions of its linked account, as a personal key does. |
| Inviting new hires | `org:admin` access token | Inviting is a sensitive action, and by default these accept only that token in a Claude Console organization. |
| Editing federation rules from CI | `org:admin` access token minted with Workload Identity Federation (WIF) | Federation-rule endpoints accept only this token, and non-interactive workloads mint it with WIF instead of logging in with `ant auth login`. |

The token-only rule in the last row also covers the service-account and federation-issuer endpoints. A service account key therefore cannot be used to manage service accounts.

For the first two rows, the header is a free choice. Console Admin API keys, personal keys and service account keys can each be sent in `x-api-key` or in `authorization: Bearer`.